**Q: I inherited a GoHighLevel setup from a colleague and have no idea which bots exist or which ones are talking to customers. Where do I start with the AI Agents for GoHighLevel plugin?**

Start with `show-ai-agents`. This skill in the MakeBox plugin for Claude lists your GoHighLevel AI agents across three types: Conversation AI chat and SMS bots, Voice AI phone agents, and Agent Studio agents. For each one, it explains in plain words what the agent does and whether it answers customers now. That addresses both of your unknowns, namely which agents exist and which are currently replying. If you then want to turn one on or off, the plugin has a different skill for that, `switch-agent-mode`.